**A free upgrade for Haiku, or a trade?**

*Someone told me the Haiku coding prompt for the advisor tool is strictly better than the default. True?*

It's a trade. The advisor tool (beta) lets an executor such as Claude Haiku 4.5 consult a stronger advisor model, and Anthropic's Haiku coding block is system prompt text that pushes for earlier consults. Anthropic compared close variants of it with the tool's built-in default on two internal benchmarks. On coding, Haiku pass rates rose by roughly 7.5 percentage points. On browse comprehension (n = 1,266), accuracy fell by roughly 4 percentage points. You buy coding quality with lookup accuracy, so the block suits predominantly coding or write-task workloads, and both figures describe close variants of the published text.